An IT administrator is asked whether a team may move a regulated workflow, one that already requires an audit trail, into Claude Cowork. She goes looking for where Cowork's activity would be recorded. It isn't captured in audit logs, and it isn't included in data exports either. For that reason, Cowork is not the right tool for regulated workflows that need an audit trail. One record does exist: the Compliance API returns transcripts of Cowork sessions, but only for Claude Enterprise organizations. An organization that is not on Claude Enterprise cannot retrieve those transcripts through that API. The administrator's answer to the team is to keep this audit-dependent workflow out of Cowork.